**We assumed `CreateInference` would also cover batches on Claude Platform on AWS, since they live under `/v1/messages`. Is that wrong?**

It is. `CreateInference` maps to `POST /v1/messages`, and batch processing has five IAM actions of its own in the `aws-external-anthropic` namespace:

- To submit a batch with `POST /v1/messages/batches`, grant `CreateBatchInference`.
- To read one with `GET /v1/messages/batches/{id}`, or fetch its output from `GET /v1/messages/batches/{id}/results`, grant `GetBatchInference`.
- To enumerate batches with `GET /v1/messages/batches`, grant `ListBatchInferences`, which has a plural name.
- To cancel with `POST /v1/messages/batches/{id}/cancel`, grant `CancelBatchInference`.
- To remove a batch with `DELETE /v1/messages/batches/{id}`, grant `DeleteBatchInference`.

A job that submits a batch and later collects the results needs `CreateBatchInference` and `GetBatchInference`.